**Does the Claude API's preserved-thinking check care about tool calls and results, or only the chat text?**

It covers tool traffic too. A `thinking` block's signature records the conversation that came before it, and when you replay the block the Claude API verifies that this prefix is unchanged. Earlier tool blocks are part of that prefix, so client-side changes to them count as history edits of kind `blocks_modified`.

The diagnosis names two patterns. If you trim or clear a `tool_result` that was already sent, you get `tool_results_rewritten`. If you re-encode or normalize the `tool_use.input` of an earlier call on replay, you get `tool_use_rewritten`. Leave both blocks as they first went over the wire, and use server-side context editing when old results need clearing.